**Pull request: add a quotation example to the research bot (Python, Claude Fable 5.1)**

*Problem.* Since moving from Claude Fable 5 to Claude Fable 5.1, the bot's summaries more often repeat article sentences without marking them as quotations, a known difference between the two models.

*Change.* The system prompt gains one complete example: a request, a correct response, and an explanation of what makes it correct.

```python
QUOTING_EXAMPLE = """\
<example>
<user>look up how the Riverton Ledger and the Coast Dispatch each covered the Harbor Bridge closure and compare their reporting</user>
<response>
[search_news: Harbor Bridge closure Riverton Ledger]
[search_news: Harbor Bridge closure Coast Dispatch]
Both outlets agree on the basics: the bridge closed on March 3 after inspectors found cracked welds, and the state expects repairs to take about eight months. Where they differ is emphasis. The Ledger treats it as a local-economy story. The Dispatch frames it as a funding failure; its editorial calls the closure "entirely foreseeable." Read together, the Ledger explains who is affected now and the Dispatch explains how it came to this — neither account alone gives the whole picture.
</response>
<rationale>CORRECT: The response is organized around where the two outlets agree and differ, not as a walk through either article. Each outlet's reporting is conveyed in one or two sentences of the assistant's own indirect speech. One short marked phrase from one source; every other claim is reworded. The response is still specific and complete.</rationale>
</example>
"""
```

*Notes for reviewers.*

- Anthropic's version has two `[web_search: ...]` lines. They now name our tool, `search_news`, so the model reads them as templated tool output and does not take them for text to emit.
- Please keep the rationale. It states the target: comparison as the structure, indirect speech, one short marked quote, rewording elsewhere, and no loss of detail.

*Rollout.* Only new sessions get the edited `system` value. Changing it in a running session fails the Claude API's prefix check, which passes a thinking block only while everything before it is unchanged, and invalidates the prompt cache from that point. Running sessions that need new instructions receive a mid-conversation system message.